**Test plan: turn boundaries for a task-budgeted agent**

*Scope.* These cases verify how our message builder labels conversation events for an agent on `claude-haiku-5-5` that uses task budgets (beta) on the Claude API. A task budget is a token allowance for one agentic turn, also called an agentic loop: all of Claude's work in response to one user message that has no tool results. One turn may stretch over several requests.

**Case 1: plain text after the model ended its turn.**

```json
{ "role": "user", "content": "Continue." }
```

Expected label: new turn, fresh budget. This applies when the previous turn ended because its budget ran out. Caveat for the log: today the countdown still counts history from earlier turns for as long as it remains in the context.

**Case 2: only a `tool_result` block.** Expected label: same turn, no refresh. The client is resolving a tool call that belongs to the turn in progress.

**Case 3: a tool result with extra text.**

```json
{
  "role": "user",
  "content": [
    { "type": "tool_result", "tool_use_id": "toolu_01", "content": "<npm audit output>" },
    { "type": "text", "text": "Also check the Dockerfile." }
  ]
}
```

Expected label: same turn. The added instruction does not change the result.

**Case 4: server-side compaction in the middle of a turn.** Compaction summarizes earlier conversation content. Expected label: same budget, not reset. Whatever the turn consumed before the compaction stays counted.

**Case 5: server-side compaction at the start of a turn.** Expected label: tokens from before the turn are excluded, even though the compaction summarizes them. Today this exclusion covers only the budget carried across a server-side compaction, and earlier turns' history that is still in the context continues to count.